A general counsel finished the setup questions for Anthropic's AI Governance plugin last month. Since then her team has changed shape, and she wonders where her answers went and whether she can change them.

In the `ai-governance-legal` plugin, part of the claude-for-legal repository, the cold-start-interview skill has Claude write the interview results into a Markdown document titled "AI Governance Practice Profile", saved at `~/.claude/plugins/config/claude-for-legal/ai-governance-legal/CLAUDE.md`. Its opening line carries the date and the instruction "Edit this file directly." For a small correction she can open the file and type the change. To start over, she runs:

```
/ai-governance-legal:cold-start-interview --redo
```

That flag repeats the full interview and overwrites the file. The profile matters because the plugin's other skills read from it, so they all work from the same understanding of her practice.